A support team manager wants everything one colleague wrote about a refund bug, whether it landed in chat or in the ticket tracker. That is an either-or condition on the place combined with a firm condition on the person.

Glean's `POST /rest/api/v1/search`, documented in the enterprise-search skill of Anthropic's anthropics/claude-tag-plugins repository, handles this through `requestOptions.facetFilters`, a list of structured filters. Separate entries are AND'd, while the `values` within one filter are OR'd. Each value pairs a `value` with a `relationType`, which is one of `EQUALS`, `ID_EQUALS`, `LT`, `GT` or `NOT_EQUALS`.

```json
"facetFilters": [
  {"fieldName": "datasource", "values": [
    {"value": "slack", "relationType": "EQUALS"},
    {"value": "jira", "relationType": "EQUALS"}]},
  {"fieldName": "author", "values": [
    {"value": "...", "relationType": "EQUALS"}]}
]
```

This matches Slack or Jira documents that also have the given author. Real Glean supports the `author` facet, but only `datasource` is universally supported.